**Q: I assumed CLAUDE.md only guides Claude while it writes code. If a teammate's pull request breaks a rule in that file, will Code Review even notice?**

It can. `CLAUDE.md` contains project instructions that Claude Code reads for every task, and that includes reviews. Project-wide rules belong in your repository's `CLAUDE.md` or `AGENTS.md` files. When a change clearly breaks one of their rules, Code Review can flag it.

The severity isn't fixed. Code Review can flag the violation at whichever severity level fits the issue. If you want these violations always ranked high, add an instruction to `REVIEW.md`, the review-only file, that treats any `CLAUDE.md` violation as Important. Some `REVIEW.md` instructions need the root file on a protected default branch.